Ngozi administers API access at a large insurance firm whose account is handled through Anthropic's sales team. A colleague at a smaller company, who signed up on their own, mentions a reorganized sidebar. Ngozi wants to know whether she has to request it or flip a setting for her organization.

She has to do neither. Anthropic's changelog says the Claude Console's new navigation, which groups pages into sidebar sections and adds a top bar, is on for every Claude Console organization. That covers both self-serve organizations, like her colleague's, and sales-managed ones, like hers. There is nothing to turn on. The only step is to open the Claude Console, where the new navigation appears.